**Format rules for `policyHelper.path`**

`policyHelper.path`, the Claude Code managed setting that names the executable computing managed settings, takes a string holding an absolute path. The path must be in normalized form, which means it contains no `.` or `..` segments. Windows adds two requirements: the value must be a drive-letter path or a UNC path, and it must end in `.exe`. When the value breaks any of these rules, the helper run fails, and a failed startup run makes Claude Code print the reason and refuse to start.

```json
{
  "policyHelper": {
    "path": "/usr/local/bin/claude-policy"
  }
}
```